A measured behavior pattern might be a product of when the data was collected, which day of the week it was, or the linguistic and cultural context of the users. In Anthropic's February 2026 study of Claude.ai conversations, rates of AI fluency behaviors stayed stable across days and across six languages. Anthropic interpreted this as suggesting that consistent habits of engaging with AI lay behind the patterns captured in the AI Fluency Index.